**Q: For my advanced students I usually just hand out two extra documents. Would that count as an extension under Anthropic's k12-lesson-differentiation skill?**

It would not if the extra documents cover the same argument. The skill's social studies reference sets a quality test, part of rule R7, that every above-level extension must answer: "what new disciplinary thinking does this require that the at-level student isn't already doing?" Claude is told to reject an extension in three cases: when it only adds more sources covering the same argument, when it only swaps notation or vocabulary, and when it is a restatement. Quantity alone does not pass. Two extra documents would need to come with a kind of thinking that the at-level worksheet does not already ask for.